Rashid heads IT at a consultancy full of tinkerers. He expects that someone, annoyed by the company's sandbox script, will point Claude Code at a do-nothing script through a personal settings file or a shell variable.

Managed settings close that route. `CLAUDE_CODE_PROCESS_WRAPPER` (Claude Code v2.1.208 or later, ignored on Windows) names the corporate launcher for the processes that Claude Code starts from its own binary. When more than one source sets it, the managed settings value overrides both `~/.claude/settings.json` and a value exported in the shell. Rashid therefore places this block in managed settings:

```json
{
  "env": {
    "CLAUDE_CODE_PROCESS_WRAPPER": "/opt/corp/launcher"
  }
}
```

With it deployed, users can't point Claude Code's self-spawned processes at a different launcher. Sessions that users start themselves in a terminal still run however they were invoked.